Customer comments about Nadia's house-cleaning service are scattered across emails and support tickets. She senses a pattern in the complaints but can't name it, several reviews sit unanswered, and a few regular clients seem to have drifted away.

The Claude Small Business plugin includes a skill, meaning a set of instructions for one task, called `review-reputation`. It gathers reviews and customer feedback into themes, drafts review replies and spots customers who've gone quiet. Its default tools are Gmail, HubSpot, Monday.com, PayPal, Shopify, Square, Stripe, Zoho CRM and Zoho Desk.

Nadia adds the plugin on a Pro, Max, Ultra, Team or Enterprise plan and connects her tools when asked. She then types `/` to pick the skill or describes the job in plain English. The replies are drafts, and nothing posts until she approves it.